When an organization's private repositories are absent from Claude's repository picker because the GitHub organization requires single sign-on (SSO), the missing piece is authorization of the Claude app for that specific organization. A new connection does not supply this authorization automatically, so removing GitHub in Claude settings and connecting it again leaves the problem in place. The fix is to authorize the Claude app at github.com/settings/applications.